**The example hook configuration in the plugin-structure skill**

Anthropic's plugin-structure skill shows a hook (a JSON event handler in a Claude Code plugin) as an event name mapped to an array of entries. Each entry holds a `matcher` and a `hooks` list:

```json
{
  "PreToolUse": [{
    "matcher": "Write|Edit",
    "hooks": [{
      "type": "command",
      "command": "bash ${CLAUDE_PLUGIN_ROOT}/hooks/scripts/validate.sh",
      "timeout": 30
    }]
  }]
}
```

In the skill's example layout, scripts such as `validate.sh` and `check-style.sh` are kept in `hooks/scripts/`, beside `hooks/hooks.json`.